**Switching between repositories in the changes pane**

Working across several repositories in Claude Code yields one tab per repository atop the changes pane, replaced by a menu when there are too many. Clicking selects one; the left and right arrows also work when the pane holds the keyboard. The set covers the starting repository plus folders brought in by `/add-dir` or `--add-dir`, excluding folders already reachable. For a session begun outside any repository, it extends to repositories below its folder where Claude edited files, then any directly inside, unless that is the home folder. The `diff` mod's `/diff` pane applies these rules.